**Q: I'm a little nervous about rate limits. I heard the eval-audit-and-sweep skill has Claude check with me before it starts firing off runs. True?**

True. The eval-audit-and-sweep skill in anthropics/cwc-workshops has a step called "Check in before launching," in which Claude uses `AskUserQuestion` to confirm several settings in one pass. It confirms which models you have access to, how many examples to run per cell (a cell being one model and parameter combination in the sweep grid), and how many trials to average over. The last item addresses your worry: Claude confirms a concurrency cap if you are concerned about rate limits.